**I turned on `event_deltas[]` for my Claude Managed Agents session stream, expecting live text from all the subagents too. None appears. Bug?**

That is the intended behavior. In Claude Managed Agents (beta), `event_deltas[]` opts a stream connection into previews of text as the model generates it, and a connection previews only the thread it is reading. The session-level stream is the primary thread, so previews from a child thread never show up on it.

To follow a subagent live, connect to that subagent's session thread at `/v1/sessions/{session_id}/threads/{thread_id}/stream`. This endpoint accepts the same `event_deltas[]` parameter as the session-level stream. Previewing three subagents at once therefore takes three thread stream connections, one for each. The `session.thread_created` event on the primary stream gives you each new thread's `session_thread_id`.